**Why agent-influenced log lines are filtered in openshell-policy**

An agent in an NVIDIA OpenShell sandbox picks parts of every log line: the path of the binary, the host and the request path. In the openshell-policy reference in anthropics/claude-quickstarts, such lines determine which network grants `promote` keeps and which `shrink` removes, so a forged line would matter. A line therefore never counts as use unless it names a rule in the sandbox's current policy, comes (for a connection) from a binary that rule lists, and passes a strict parse. The parser, `shorthand.py`, demands a single event, no control characters, exactly one policy token at the end, and no spaces or brackets in the agent's text.